An advisor to several young technology companies gets the same question from a founder who has just hired her fifth employee: which accounting setup suits a company this small, and what happens when the company outgrows it?

One option the advisor can point to is QuickStart, an accounting plugin for Claude listed in the Claude marketplace. Its stated audience fits this founder, because the plugin is built for early-stage tech startups. The listing also speaks to the second half of her question. Its wording is: "Built for early-stage tech startups, with a path to NetSuite as you grow."

The advisor passes on both points, noting that the path to NetSuite is the listing's own claim, and sends the founder to claude.com/marketplace/plugins/quickstart, where the plugin is added to Claude.